Reviewing the git logs is a useful opening step for a Claude agent that resumes a task in a fresh context window. Git keeps a log of what has been done and holds checkpoints that can be restored. Claude's latest models (the current lineup includes Claude 4.6 and later models) perform especially well at using git to track state across multiple sessions. The startup prompt can pair the git history with a progress notes file and a structured test file:

```text
Review progress.txt, tests.json, and the git logs.
```